**Reading what changed in a Centralized Management setup**

Changes to a parent organization's Centralized Management setup are described in the Claude Compliance API by one of ten values. The setup's progress is reported as `started`, `restarted`, `abandoned` or `completed`. Changes to the proposed administrators appear as `nominee_added`, `nominee_removed` or `nominee_role_changed`. The remaining values are `child_joined`, `force_approved` and `unspecified`. All of them are values of the `action` field on the `parent_organization_centralized_management_setup_updated` activity, listed by `GET /v1/compliance/activities`.